**Q: Claude Code gave me a plan in plan mode and it looks reasonable at a glance. How do I know it's good enough to accept?**

Question it before accepting. Claude Academy's AI-native SDLC playbook suggests asking Claude three things: what the change could break, which step carries the most risk, and which other options it chose not to take. Revise the plan based on the answers. The playbook's test for being finished is whether an engineer who never saw your conversation could implement the change from the plan alone. If the plan depends on context that exists only in the chat, keep iterating. Once a plan is solid and you accept it, the implementation is often a single pass.